**Q: What will the S&P Global M&A tear sheet tell me about who owns a company, and what if there's no such data?**

A: Ownership is covered by a compact block called the Ownership Snapshot, included when the data tools return something. Under the Investment Banking / M&A reference of S&P Global's tear-sheet skill, it lists the top 3-5 institutional holders by ownership percentage, if available, and gives insider ownership as one aggregate percentage. For a PE-backed company (one backed by private equity), it names the sponsor, the acquisition year and the ownership stake. If the tools return no ownership data, the Ownership Snapshot is left out entirely; showing placeholders is not an option.